**When MDM and `managed-settings.json` settings stop applying**

Most Claude Code settings that an organization distributes through MDM or `managed-settings.json` are turned off, by default, once a Claude apps gateway starts delivering settings of its own. An administrator whose gateway delivers no settings yet, and who wants to push `CLAUDE_STREAM_IDLE_TIMEOUT_MS`, should therefore first learn how Claude Code combines its managed sources. The trigger is the first settings-delivering policy under `managed.policies` in the gateway's `gateway.yaml` file.